An editor pressed Stop in a video production tool, and a minute later a render started anyway. The agent had requested it before the interruption, and the app's worker reached that request late.

The app is built on Claude Managed Agents (beta), and `start_render` is a custom tool, which the application executes on its own side. A call can close before the application gets to it, for example after the session is interrupted. The application should skip any call that closed before it ran the tool.

This check is in addition to reading `evaluated_permission`, the outcome of the tool's permission policy: run on `allow`, confirm first on `ask`, skip on `deny`. Just before starting a render, the worker therefore needs two answers: whether the call is permitted, and whether it is still open. A closed call is skipped.